Mei keeps a spreadsheet of the add-ons that her architecture studio's staff use with Claude, with a column for the parts that each one ships with. A colleague has asked for the side panel that goes with the Abo Fles plugin, and she needs to fill in its row.

The add-on is Abo Fles Pane, a plugin that puts a pane for Abo Fles beside the chat. Its listing in the Claude marketplace has a "What’s included" heading, and under it exactly one component is named: `register.tsx`, labelled "Hook". Mei therefore enters a single item, with `register.tsx` as the name and hook as the type.

She also adds a dependency note to the row, since the listing describes Abo Fles Pane as a companion of the Abo Fles plugin, which it needs. The listing is at https://claude.com/marketplace/plugins/abo-fles-pane.